# How to measure, rank and report in the early reachability audit

The early reachability audit is stage 2 of the attack-surface-analysis skill in the Claude Security plugin for Claude Code. It asks Claude for numbers rather than adjectives, both for each item and in the final report.

**1. Measure each item.** Record its sensitivity properties, such as parsing attacker-controlled input or handling credentials, and its complexity numbers. The skill's model phrasing is "complexity 41 across 212 lines with 9 allocation sites", in place of "very complex". State how each measure was taken. Where a measure does not fit the language or format, record n/a instead of inventing a figure. Count by reading, using the text tools that SKILL.md allows, and run no complexity tool.

**2. Rank the inventory.** Sort by exposure first. An item reachable before more of the three boundaries (authentication, victim interaction, required state transition) ranks higher, with pre-authentication 0-click paths at the top. Inside a tier, order by the number of sensitivity properties, and then by the complexity measures.

**3. Report the totals.** Include these figures:

- the entry points inventoried
- lines of code (LoC) reachable before each boundary, as an absolute number and as a percentage of core LoC, recording what was counted as "core"
- both configurations wherever a boundary is configuration-created, for example when authentication is optional or off by default; these are the default configuration and the one enabling the strongest authentication the program supports
- items per boundary and per intent class
- state-ordering findings, grouped by shape
- unintended-early and boundary-bookkeeping findings, grouped by boundary

**4. Keep unproven items apart.** An item whose trace could not be completed is listed separately and stays out of every claim and count.